Gradial, which runs marketing execution for enterprise teams with AI agents, evaluates models continuously against real customer workloads. One of the evaluation frameworks its team built tested models on 25 real content execution tasks from enterprise campaign workflows, at easy, medium and hard difficulty levels. The tasks ranged from adding compliance disclosure components to creating full dynamic web pages and emails with multi-section layouts and table structures, according to Anthropic's case study.